**Handling organization admins from code**

An operations engineer may prefer to manage a Claude Console organization's admins with programmatic calls. That option arrived on January 7, 2027, when admin management was added to a Claude Platform API. The addition did not extend to all organizations, only to most of them. The interface that gained this ability was the Admin API.